**Q: I figured that once we tag projects, everything we do with Claude gets a cost code, including API calls and Claude in Slack. Right?**

No. Project tags, in beta on Claude Enterprise plans, report spend by code only for certain work done in projects. They don't apply to:

- Claude Code on the web, except in projects on the new version
- Claude for Office
- Claude in Chrome
- Claude Design
- Claude in Slack and Microsoft Teams
- Artifacts
- Voice mode
- The Claude API or the Claude Console
- Claude Code through Amazon Bedrock, Google Cloud Vertex AI, a gateway, or an API key

Both of your examples are on that list. So is Claude Code for any developer who runs it with an API key.